**MCP Inspector load testing: CI thresholds and baselines**

Load testing in the MCP Inspector, the reference tool for testing and debugging Model Context Protocol (MCP) servers, supports CI thresholds and baselines. CI stands for continuous integration. These two features accompany the concurrent and sustained load that the Inspector can apply to a server. Of the Inspector's clients, the CLI, started with `npx @modelcontextprotocol/inspector --cli`, is the scriptable and machine-readable one intended for CI, shell pipelines, and coding agents, and it is one of the clients that can run load tests.